So that blocked employees could quote a case number, a developer at an appliance repair network put it in the ID field of his screener's replies to Anthropic, with the first words of the prompt attached. Nobody ever saw the number.

The two optional verdict fields in Inference hooks (Claude Enterprise organizations only) reach different readers. `deny_reason` is what the end user sees when the AI security server returns `deny`. It is ignored on `allow`, and on a file frame, the check of an uploaded file, it might not reach the user. `reference_id` is never shown to the end user; it is recorded on the denial's `inference_hooks_request_denied` compliance activity. It has to stay opaque, without request content or personal data, so the prompt words must come out.

```json
{
  "action": "deny",
  "deny_reason": "Blocked by rule 12. Quote case 4471 to IT.",
  "reference_id": "case-4471"
}
```